**CircleCI connector for Claude**

CircleCI is listed on the Claude marketplace at claude.com/marketplace/plugins/circleci as a connector for CI/CD (continuous integration and delivery) work. Its listing names three jobs a user can do directly from Claude: manage CI/CD pipelines, debug failed builds, and optimize test suites. The listing adds that this takes "no terminal required." The connector is backed by the CircleCI MCP Server, a remote server that CircleCI hosts.